**Q: I configured Claude Code in my terminal. I assume I now have to redo everything for the VS Code extension and the desktop app?**

No. On your own machine, Claude Code in the terminal, the VS Code extension, the JetBrains extension and the desktop app all read the same JSON settings files, such as `~/.claude/settings.json`. A setting that you saved for the terminal is in a file the others read too.

A Claude Code cloud session is the exception, because it runs on a different machine and reads only some of those files. Your user file `~/.claude/settings.json` doesn't reach it. A project's `.claude/settings.json` reaches it only once committed to version control, and among organization-managed settings only the server-managed ones from the claude.ai console get there.